Azure hands over a token without complaint, yet Anthropic won't accept it. The service, a sneaker-resale listing writer on App Service, has two user-assigned managed identities plus a system-assigned one, and its access rule names one of the user-assigned pair.

In Workload Identity Federation with Microsoft Entra ID, the federation rule compares the token's `oid` claim, the identity's object ID, before granting Claude API access. This token request never said which identity it wanted, so it silently fell back to the system-assigned identity, and the `oid` match failed.

Adding `client_id=<IDENTITY_CLIENT_ID>` to the token request selects the intended identity. Azure recommends always including it. On a resource with no system-assigned identity enabled, omitting it produces a different symptom: the token request itself fails outright as soon as a second user-assigned identity is attached.